**Does Claude Code send any telemetry about what plugin hooks are measuring? I'd like to see it in our own dashboards.**

Yes. With OpenTelemetry export turned on, Claude Code logs an event named `claude_code.hook_plugin_metrics`, whose `event.name` attribute is `"hook_plugin_metrics"`. It fires when a hook from an official-marketplace plugin emits metrics for a single invocation. The point is to let you watch plugin behavior, such as finding rates, costs, and durations, in your own observability stack.

Events travel over the OpenTelemetry logs/events protocol, so you need telemetry enabled and a logs exporter configured:

```bash
export CLAUDE_CODE_ENABLE_TELEMETRY=1
export OTEL_LOGS_EXPORTER=otlp
export OTEL_EXPORTER_OTLP_PROTOCOL=grpc
export OTEL_EXPORTER_OTLP_ENDPOINT=http://localhost:4317
```